Several settings levels can each add text to a Claude Tag workspace's `instructions`, so their origin is reported as a list, not as a single object. Each element offers six read-only nested attributes, `default`, `slack_channel`, `slack_default`, `slack_grid_channel`, `slack_parent_channel` and `slack_workspace`, matching the six that `items.sources.guest_policy` has for the guest policy. In the Anthropic Terraform provider, which is public beta software, this list of contributing levels belongs to the `anthropic_beta_claude_tag_slack_workspaces` data source and is named `items.sources.instructions`.